**Am I correct that Motion Creative Analytics can also be used to study competitors' ads, not just my own?**

You are. The listing for Motion Creative Analytics, a plugin in the Claude marketplace that connects Claude to Meta ad data, says users can research competitor ad libraries for trends and inspiration. Competitor research appears there alongside analysis of your own creative performance. The same listing names three kinds of material the plugin gives access to: demographic breakdowns, creative transcripts and performance reports. Its tool list includes `get_workspace_competitors`, `get_demographic_breakdown`, `get_creative_transcript` and `get_reports`.